# Reference card: what the Claude button samples share and where they differ

One design serves both buttons of Claude Platform OAuth (beta): the sign-in button, for signing in with Claude, and the Linked billing button. Their sample HTML differs in only two places, the `href` and the text.

| | Sign-in button | Linked billing button |
|---|---|---|
| Element | `<a>` | `<a>` |
| Class | `claude-button` | `claude-button` |
| Sample `href` | `/auth/claude` | `/claude/billing/link` |
| What the route starts | The sign-in | The approval |
| Who hosts the route | The application's back end | The application's back end |
| Sample text | Sign in with Claude | Link your Claude organization |
| Needs the Claude button CSS | Yes | Yes |

In outline, with the SVG abbreviated, the two anchors look like this:

```html
<a class="claude-button" href="/auth/claude"><svg ...>...</svg> Sign in with Claude</a>

<a class="claude-button" href="/claude/billing/link"><svg ...>...</svg> Link your Claude organization</a>
```

The abbreviated part is identical in both samples. It is the Claude logo, written inline and positioned before the label, with these values:

| Attribute | Where it appears | Value |
|---|---|---|
| `viewBox` | `<svg>` | `0 0 24 24` |
| `width` | `<svg>` | `20` |
| `height` | `<svg>` | `20` |
| `aria-hidden` | `<svg>` | `true` |
| `fill` | `<path>` | `#D97757` |

Neither `href` is an Anthropic address. Each one names a route in the developer's application, so the back end needs a route that begins the sign-in for the first button and a route that begins the approval for the second.